**Q: A `modelSettings` block showed up in my Claude Code settings file and I never typed it. What is it and what put it there?**

Claude Code wrote it. `modelSettings` saves an effort level separately for each model you use, and Claude Code records `low`, `medium`, `high`, or `xhigh` there, under the model you're using at the time, after either of these actions:

- In an interactive session on your machine, you save a level as your default with `/effort` or with the effort slider in the `/model` picker.
- In the VS Code extension, you pick a level in the model picker.

In some sessions `/effort` applies to that session only. If you want to undo the saved level for the current model, run `/effort auto`.